Customers keep emailing a support specialist at an event-planning startup to ask how to set up the company's workflow package in Claude. He needs written steps.

Anthropic's "The Complete Guide to Building Skills for Claude" offers a four-step installation template for such a package, called a skill:

```
## Installing the [Your Service] skill
1. Download the skill:
- Clone repo: `git clone https://github.com/yourcompany/skills`
- Or download ZIP from Releases
2. Install in Claude:
- Open Claude.ai > Settings > skills
- Click "Upload skill"
- Select the skill folder (zipped)
3. Enable the skill:
- Toggle on the [Your Service] skill
- Ensure your MCP server is connected
4. Test:
- Ask Claude: "Set up a new project in [Your Service]"
```

The steps are download, install, enable and test. The MCP server in step 3 gives Claude access to the service. He substitutes his service's name and repository.